**Avoiding gaps in an on-call handoff brief**

A handoff brief can miss an event, lack the details needed to triage at 2am, or go unread. Each gap has a fix in the prompt given to Claude Cowork. Listing pages, customer-support escalations and deploys by name stops items from falling between systems. Asking for status, cause and what to watch on every item gives the next shift a triage-ready format. Directing the brief to the folder and to #oncall covers both the record and its visibility. The three habits are naming sources, specifying fields and stating the destination.